Data with several batches calls for highly variable genes that vary across those batches. The call below selects 2,000 of them: `batch_key` names the batch column and `layer="counts"` makes it work on raw counts. It uses the `seurat_v3` flavor, the option recommended for multi-batch data in the data preparation reference of the scvi-tools skill in Anthropic's Bio-Research plugin.

```python
sc.pp.highly_variable_genes(adata, n_top_genes=2000, flavor="seurat_v3", batch_key="batch", layer="counts")
```